An agent built with Claude's Managed Agents can read webpages and PDFs as soon as it has the agent toolset, because fetching is enabled there by default. To control which domains are involved, supply domain lists without paths; to bound the size of fetched content, set `max_content_tokens`. Both go on the entry within the toolset named `web_fetch`.